**Moving chats between two personal Claude accounts**

Suppose someone has two personal Claude accounts and wants the chat history of the first to appear in the second. That transfer is unsupported: migrating data between personal accounts is not something Claude offers. Downloading the first account's data does not provide a workaround, since the files produced by Claude's data export cannot be imported into a different personal account.